# How to Move a Rust Claude API Program from a Laptop to CI

Suppose this program, written with the Rust SDK for the Claude API, runs on your laptop after `ant auth login`, and you now want a continuous integration (CI) job to run it.

```rust
use anthropic::{
    Client,
    types::messages::{MessageCreateParams, MessageParam, Model},
};

#[tokio::main]
async fn main() -> anthropic::Result<()> {
    let client = Client::from_env()?;
    let params = MessageCreateParams::builder()
        .model(Model::ClaudeOpus5_6)
        .max_tokens(1000)
        .messages([MessageParam::user("Suggest a title for this week's build report.")])
        .build();
    let message = client.messages().create(params).await?;
    println!("{}", message.text());
    Ok(())
}
```

**1. Identify the credential in use today.** Once you have signed in through the `ant` command-line tool, the SDK picks up those credentials automatically. The exception is a set `ANTHROPIC_API_KEY` environment variable, so check your shell for one.

**2. List the alternatives.** Claude Platform's Authentication documentation sets four methods side by side: CLI sign-in, Workload Identity Federation, App Attest and API keys. A team that knows only keys and browser sign-in has seen half of that list, since App Attest and Workload Identity Federation authenticate to the platform too.

**3. Match the method to the environment.** CLI sign-in is the recommendation for local development. Code that runs in CI, or on a server with an identity provider, should be set up with Workload Identity Federation instead.

**4. Revisit the model.** The line `.model(Model::ClaudeOpus5_6)` fixes which Claude model answers on every CI run. Before scheduling the job, open the Models overview, which compares Claude models by capability and by cost, and confirm that the choice suits a task as small as titling a report.